**No `amr` in the assertion from Claude. So this user logged in without MFA?**

That conclusion doesn't follow. In Enterprise Managed Auth (available on Claude Team and Enterprise plans), Claude can sign an identity assertion, a JWT that your connector's authorization server exchanges for an access token. The claims `auth_time`, `amr` and `acr` are all optional in these Claude-issued assertions. Claude passes `amr` and `acr` along unchanged from the identity provider, and an absent `amr` doesn't mean the user skipped multi-factor authentication. When `auth_time` is present, it records when the identity provider authenticated the user, or otherwise when the user signed in to Claude.